# Pre-flight runbook: `ant` against Claude Models on Google Cloud (Anthropic managed)

Run through these steps in the shell where the `ant` CLI will make its calls. For this offering, the credential is Google Application Default Credentials. Neither `ant auth login` nor an Anthropic API key is the way in.

**1. Credentials.** Have Google Application Default Credentials set up on the machine.

**2. Identifiers.** The CLI needs a Google Cloud project ID and a workspace ID. Choose variables or flags:

| Value | Environment variable | Flag |
|---|---|---|
| Project ID | `ANTHROPIC_GOOGLE_CLOUD_PROJECT` | `--google-cloud-project` |
| Workspace ID | `ANTHROPIC_GOOGLE_CLOUD_WORKSPACE_ID` | `--google-cloud-workspace-id` |

**3. Competitors.** Four kinds of setting can take precedence over the Google Cloud ones: an API key, an authentication token, a configuration profile, and Anthropic's federation variables. Leave competing settings unset before running a command.

**4. Confirmation.** Ask the CLI which source it selected.

```bash
# Identifiers set as environment variables:
ant auth status

# Identifiers passed as flags, so repeat them here:
ant auth status \
  --google-cloud-project <project-id> \
  --google-cloud-workspace-id <workspace-id>
```

Proceed when the `Google Cloud` row is marked `(active)`. If another row has the mark, that row names the credential source that won, and step 3 needs another pass.

**Automation warning.** Step 4 depends on reading the output. `ant auth status` reports what was selected and doesn't test whether anything is healthy, so don't replace the step with a check on the command's exit status.